`x-ratelimit-remaining-requests` and `x-ratelimit-remaining-tokens` report how much rate-limit capacity is left, one for requests and one for tokens. Both keep their OpenAI names and are fully supported by the OpenAI SDK compatibility layer, which is Anthropic's way of testing Claude models through an official OpenAI SDK. Code that already reads this pair can go on using it against the Claude API. The limits themselves follow Anthropic's standard limits for the `/v1/messages` endpoint.